**Q: What exactly is a "meeting bot" in the Zoom plugin's docs?**

The meeting-bots guide in the partner-built Zoom plugin (part of the anthropics/knowledge-work-plugins repository) defines a meeting bot as a headless application, meaning one with no user interface, that joins a Zoom meeting as a participant. Once inside, it does work such as recording, transcription, real-time AI processing or automated interactions. The guide names sentiment and summarization as examples of that AI processing. Its feature list also covers joining meetings programmatically, accessing raw audio and video data, and explicitly starting and stopping raw recording.